A chief of staff has a forty-page quarterly report and thirty seconds on the all-hands agenda to explain it. She would like something that plays like a short video, but she has no editing software or animation skills. Claude Motion, in beta on Team and Enterprise plans since October 8, 2026, builds an animation from a prompt. She types "/motion" in the Claude message box, which brings up the Motion option, and asks for a 30-second explainer of the report. If a scene runs long or a label is wrong, she can adjust it in the editor or ask Claude to change it. When it is ready she downloads it as an MP4 file. The same approach serves an animated chart in a board deck or a product walkthrough for customer onboarding.